`spellcheck`, the Claude Code setting that underlines misspelled words in the prompt input, has user or managed scope. You can set it in your user file, `~/.claude/settings.json`, and an organization can deploy it in managed settings. When more than one tier sets it, the block from the highest tier applies as a whole. Its fields (`enabled`, `checker`, `language` and `color`) therefore all come from that one block.

```json
{
  "spellcheck": { "enabled": true, "language": "en_GB" }
}
```